**When to ask before creating profiles**

Your account team comes first, and user profiles come second, in one case of offering Enterprise Frontier Safeguards (EFS) to your own customers. That case is a non-promptable offering on a cloud platform, a category that includes Claude Platform on AWS. The wider terms you may know, namely serving all end customers and using a single shared user profile for most of them, are stated for Claude Platform. The account team tells you which requirements apply to your cloud platform offering.